`npi_search` is the discovery tool of Claude's NPI Registry connector, which accesses the CMS registry of US healthcare providers. Its queries are flexible and can combine first and last name, organization name, location (city, state or ZIP) and specialty/taxonomy descriptions. The tool also supports wildcards and name alias expansion.